**We prune history and retire tools as a conversation moves on. What has to survive once async tool calls are involved?**

On the Claude API, an async call is one first answered with `"status": "running"`. Three rules apply:

- While the call runs, keep the call and all its results in `messages`.
- After it ends, keep the call and its first result for as long as `messages` contain a later result of that call.
- Keep the tool's definition in every later request of the conversation, even after the call has ended. Without it, the request returns a 400 error.

Retiring the tool by deleting its definition therefore fails. To stop Claude from calling it, use mid-conversation tool changes.